Anthropic's webinar "Claude Code for Data Engineering" covers documentation as well as incident work. It teaches how to construct requirements and design documentation through iterative dialogue with Claude, working back and forth over several exchanges. The documents are structured for two kinds of reader, so that both human teammates and Claude sessions can act on them. The session can be watched on demand on claude.com.